A developer on a small startup team has a login bug in which access tokens fail to renew, and several tests are failing. He wants the agent to keep trying fixes until the tests pass, with an upper limit on attempts.

The help command of the Ralph Loop plugin for Claude Code, in anthropics/claude-plugins-official, gives an example bug fix of this kind:

```
/ralph-loop "Fix the token refresh logic in auth.ts. Output <promise>FIXED</promise> when all tests pass." --completion-promise "FIXED" --max-iterations 10
```

The prompt states the promise, the tagged phrase that signals completion, and the condition for outputting it. `--completion-promise "FIXED"` names that phrase, and `--max-iterations 10` caps the run at 10 iterations. In the example, the loop attempts fixes, runs tests, sees failures and iterates on the solution, all in the current session.